# Sizing the work: a form-filling agent moves from Claude Haiku 4.5 to Claude Sonnet 5.6

An engineering lead estimates four of the migration tasks for a Go service that drives a desktop app and returns a JSON report.

**Small: relocate the output schema.** The service sets the deprecated `output_format` parameter. Claude Sonnet 5.6 responds with a 400 error when that parameter arrives without the `structured-outputs-2025-11-13` beta header. The value moves to `output_config.format`, which the Go SDK calls `OutputConfig.Format`. C# uses the same spelling, Java and PHP use `outputConfig.format`, and Ruby uses `output_config.format_`. Claude Sonnet 4.5 code needs this move too.

**Small: swap the computer use tool.** No version older than the `computer_toolset_20260801` toolset works on Claude Sonnet 5.6, and each one earns a 400 error. The rule reaches recent versions as well: `computer_20251124`, which Claude Sonnet 5.5 and Claude Haiku 5.5 take on Amazon Bedrock, is refused. The task is to put the toolset in the tool's place, delete the old tool's beta header, and delete any `fine-grained-tool-streaming-2025-05-14` header, which causes its own 400 error alongside the toolset.

**Large: update the request and agent loop.** With the toolset, Claude Sonnet 5.6 can issue several actions in one turn. The current loop reads a single action from each response, so it needs a rewrite and new tests.

**Optional: remove a workaround.** The service rotates its tools in groups to stay within the 20 strict tools per request that Claude 5.5 and earlier models allow. Claude Sonnet 5.6 permits 256, and it has no limits on optional or union-type parameters, so the 30 tools fit together. Other JSON Schema limitations continue to hold. The lead schedules a schema review before the grouping code is deleted.